# Code review: shortening a skill description in a Claude Code plugin

A pull request to the `formatter` plugin for Claude Code trims the frontmatter of its `lint-fix` skill:

```diff
-description: Fix lint errors and warnings in source files when the user asks to clean up or lint code
+description: Fix lint
```

**Comment 1: the target is right.** The plugin's always-on figure is the token count that it adds to every session where it is enabled, even when nothing runs. That figure is built from the names of skills, agents and commands plus their `description` and `when_to_use` frontmatter. Every user carries it, so cutting description text is a sound goal.

**Comment 2: please post the measured result.** Run `claude plugin details` from your shell rather than at a Claude Code session's prompt. The command needs the plugin to be loaded. An installed plugin or one in a skills directory qualifies, and for this working copy you can pass the folder with `--plugin-dir` in the same command:

```bash
claude --plugin-dir ./formatter plugin details formatter
```

**Comment 3 (blocking): the skill may stop triggering.** In Claude Code, a skill's description is also the text that Claude matches a request against. A shorter one can leave the skill unused on requests that it used to handle. Before merging, check triggering with a `tool_used: Skill` grader in the plugin's eval suite.

**Comment 4: there are other places to save.** Shortening works for agent descriptions as well as skill descriptions. If the plugin has grown large, the other change open to us as maintainers is to split it so that users install only the components they need. People who merely use the plugin have no such controls and can only disable or uninstall it.